# Bash prompts and web prompts in Claude Code: questions and answers

**Does every shell command prompt in Manual mode?**
No. Claude Code has a built-in set of read-only commands that run without approval. Other Bash commands ask first unless something such as an allow rule covers them.

**What about the web tools?**
WebSearch requires approval in Manual mode. WebFetch does too, except for a built-in set of preapproved documentation domains. Other permission modes change which tools ask, and in auto mode a classifier does the reviewing.

**What does a Bash prompt offer?**
It states what Claude is about to do and then lists options. For `npm test` in Manual mode these can be Yes, "Yes, and don't ask again for: npm test *", "Yes, and switch to auto mode", and No. The auto mode option is missing from some prompts, and commands such as `watch` or `find -delete` can come with only a one-time approval.

**Can I explain my answer to Claude?**
On a Bash prompt you can: highlight **Yes** or **No** and press `Tab` for a comment field. PowerShell, file, and MCP tool prompts support it too. WebFetch and browser prompts have no such field, and neither do the options that save a rule or approve for the rest of the session.

**If I approve a command or domain permanently from a worktree, where does the rule go?**
Claude Code writes it to `.claude/settings.local.json` at the root of the git repository, resolving the worktree to the main checkout. Later sessions in any subdirectory or worktree of that repository use it. The repository root isn't used in some cases, including on Windows and outside a git repository.